**Support ticket: three items that would not download**

*Reported by:* an administrator testing a script against the content endpoints of the Claude Compliance API in a Claude Enterprise organization.

*Report:* "A remote session whose ID I saved last week now gives 404 for its messages. A chat is in the list but I get none of its content. A PowerPoint attachment came back as plain text. Is our key broken?"

*Response:*

All three results match how the API behaves.

**The remote session.** Remote sessions run in the cloud. Once one has been deleted, it is no longer listed, and the messages endpoint answers 404 for it. List the sessions again; a deleted session will be missing from the result.

**The chat.** Look at its `deleted_at` field. A chat that a user deleted in claude.ai is handled differently from a deleted remote session: the entry stays in the list with `deleted_at` populated, and only the content is gone. The Compliance API cannot return that content. It also cannot return content that your organization's retention policy removed or content that was hard-deleted through the Compliance API.

**The attachment.** Nothing was deleted here. claude.ai keeps some uploads, including some PowerPoint, Word, and PDF files, as extracted text. For such an attachment the file content endpoint returns that text, and the original file is not part of what the Compliance API offers.

*Suggested script changes:* read `deleted_at` before requesting chat content, handle 404 from the remote session messages endpoint as an expected result for deleted sessions, and accept text where the upload was a document.